Marcus is adapting an agent template from Anthropic's anthropics/financial-services repository and is puzzled. The API config refers to skills and subagents by ID, yet nothing has been uploaded, so he has no IDs to type in.

In the `agent.yaml` manifests he writes paths, and the deploy script, `deploy-managed-agent.sh`, resolves them before calling `POST /v1/agents` on the Claude Managed Agents API. There are three such conventions:

```yaml
skills: [{from_plugin: ../../plugins/agent-plugins/<slug>}]
skills: [{path: ../../...}]
callable_agents: [{manifest: ./subagents/x.yaml}]
```

With `from_plugin`, the script uploads every `skills/*` under that directory, producing `[{type: custom, skill_id: ...}, ...]`. With `path`, the result is `skills: [{type: custom, skill_id: <uploaded-id>}]`. The `manifest` entry under `callable_agents`, the field for multi-agent delegation, becomes `callable_agents: [{type: agent, id: <created-id>, version: latest}]`.